**Q: I've spent an hour fighting with the Claude Code installer in my terminal. I have the Claude Desktop app already. Do I need to install something extra to use Claude Code there?**

No. Claude Code inside Claude Desktop has nothing to install. Sign in to the Claude Desktop app with a paid Claude plan, then open the "Code" tab, and you are working in Claude Code. The paid plan is the condition, so check which account you signed in with.

Since your terminal install is giving you trouble, this is also the quickest way to get unblocked. You can start working in the "Code" tab of Claude Desktop now and sort out the terminal installation separately.